Anthropic's Enterprise AI Transformation Guide for Life Sciences advises setting concrete success metrics before launching any pilot, and it says stakeholders should understand and accept them. According to the guide, the metrics typically span five dimensions: adoption, efficiency, quality, scientific and regulatory impact, and satisfaction. The advice appears in Step 2, "Launch a pilot," under a heading about aligning on clear success metrics.